Pratham's Anytime Testing Machine (ATM), a practice assessment system, had already reached more than 4,000 learners through the nonprofit's Second Chance program, which prepares young women for India's 10th-grade board exam. It had auto-graded roughly 8,000 assessments across six Indian states. The Claude customer case study on Pratham says the system was nonetheless challenging to scale: grading could be inconsistent, and no structured way existed to measure accuracy against curriculum standards.